Five attack chains that needed little to no user interaction, and that resulted in remote code execution and other critical impacts, were detailed by Anthropic on October 27, 2026. By Anthropic's account, the critical vulnerabilities were in very widely used software, browsers and operating systems among it, and were found during the preceding few months by an internal research model that had not been released. The write-up is titled "Discovering and exploiting vulnerabilities in critical, real-world software with Claude."